Jamal wrote the browser side of a Zoom Video SDK product, where custom messages go out with `cmdClient.send` and arrive as `command-channel-message` events. His team now wants a Linux bot and a Windows desktop app in the same sessions, and he needs the native equivalents.

The Zoom plugin's Web command channel example, in Anthropic's knowledge-work-plugins repository, compares the platforms. Both native SDKs send with `sendCommand`, and the first argument picks the audience:

```
Linux broadcast:    sendCommand(nullptr, msg)
Windows broadcast:  sendCommand(NULL, msg)
Targeted, both:     sendCommand(user, msg)
```

The recipient comes first in the native calls, whereas the Web form is `cmdClient.send(msg, userId)`. Receiving differs as well. Linux and Windows deliver commands through the `onCommandReceived` callback, so Jamal puts his handling logic there instead of listening for the Web SDK's `command-channel-message` event.